**Add place** is the button under **Assign access** on a Claude Tag connector's page that grants the connector to a specific Slack workspace or channel. To restrict a connector to some channels:

1. Open the picker in the **Access** column of the **Slack** row and clear the credential's checkbox.
2. Click **Add place** and choose the workspace or channel under **Where**.
3. Check the prefilled **Credential**, which you can change if the connector holds more than one, and click **Add**. Repeat for each place.
4. Click **Save changes**.

A workspace you add also covers every channel in it.